**Can someone walk me through actually building a full Compliance API sandbox? I'm unsure which parts I do myself.**

There are three steps, and only the first involves Anthropic.

1. Ask your Anthropic representative to set up a Claude Enterprise sandbox organization.
2. Create a Claude Console organization on your own at `platform.claude.com`, with the same email address.
3. Sign in to claude.ai as the primary owner of the Claude Enterprise organization. Under **Organization settings**, open the Organization and access page and use **Merge organizations** to place both under a shared parent.

The **Merge organizations** section shows up only if the organization has a parent organization and a verified domain, and it stays hidden for hybrid deployments or a parent enrolled in Centralized Management. After linking, create your keys.